**My system prompt says "pip install anything you need before starting." I copied it from a local agent setup. Fine for Claude's code execution tool?**

Remove that line. The container for the Claude API's code execution tool has no internet access, so Claude can't download or install packages at runtime. Only the pre-installed libraries are available, and pointing Claude at them is more useful. The Python 3.11 environment includes:

- **Data science:** pandas, numpy, scipy, scikit-learn and statsmodels
- **Visualization:** matplotlib and seaborn
- **Math:** sympy and mpmath
- **Utilities:** tqdm, python-dateutil, pytz and joblib

A replacement instruction could read, "Fit the regression with statsmodels and chart it with seaborn." File-processing libraries such as openpyxl and pypdf are pre-installed as well.